Waiting on a self-hosted Claude Managed Agents server that never appears after `docker compose up`? In the development Compose stack, startup has an order: a one-time job builds the database tables, and it has to finish with exit status `0` before the server can start. Until that happens, the server stays down. The job runs in the `migrate` container, so its log is the place to look:

```bash
docker compose logs migrate
```